Transcribing a two-hour podcast takes a while, and the editing assistant's developer wants Claude to see finished chapters as they come instead of everything at the end. Async tools on the Claude Messages API allow this. The application first answers the slow call with a `tool_result` whose `status` is `"running"`, and it can send new output in a progress update before the final result.

His code is the sample Python loop based on the tutorial "Build an async tool loop", which has no progress updates. Adding them takes two changes. The first is in `take_finished`, the code that waits for and collects results. It handles only calls that finish, so it must also handle and collect new output from calls that are still running. The second is in `add_results`, which puts results into `messages`. It must distinguish a call's first running result from an update, and keep the output of any update it skips.